**I'm the engineer deploying our MCP tunnel, and the org has a Claude IP allowlist. Whom do I ask, and for what?**

Ask an Owner of your organization, which means someone with the Owner or Primary Owner role. Give them the egress address of each cluster, host, or forward proxy that your Claude Enterprise MCP tunnel uses, and have them add every one to the Claude IP allowlist.

The step is necessary because the allowlist applies to both of the tunnel's tokens: connect tokens and setup tokens. Anthropic checks the address when setup runs and when a tunnel client connects, so get the entries added before you run setup.